**What the OpenSTAAD MCP Server lets Claude do**

The OpenSTAAD MCP Server, a Claude marketplace plugin made by Bentley Systems Inc., enables Claude to interact with a user's STAAD.Pro models. Through it, Claude can perform various time-consuming tasks. Bentley's listing names three as examples: defining load cases, extracting data and repetitive property setting. The list is not exhaustive, since it ends with "and more".